Library is the sidebar item that holds chats and artifacts, organized by day, in the new look in Claude, a beta layout for the web and Claude Desktop rolling out gradually on Free, Pro, Max and Ultra plans. Older chats are found there. The path to artifacts is Library > Type > Artifacts > All types. For a chat that belongs to a project, open the project instead; Projects in the sidebar lists all of them.